**OpenTelemetry tracing for the Claude API and the self-hosted Agent Proxy**

OpenTelemetry tracing for the Claude API can be incomplete for Claude Code sessions that run behind the self-hosted Agent Proxy, the public beta proxy you operate in your own network for a self-hosted environment. The traces can miss model calls that those sessions make. For sessions behind the proxy, use Claude Code monitoring.